**We just pushed a newer Claude Desktop to our managed machines, which use third-party inference. Plenty of people still have the app open from this morning. Can they just keep going?**

Have them restart it. After you install a new version of Claude Desktop on third-party (3P), meaning the standard Claude Desktop app plus the managed configuration that activates third-party inference mode, any Claude Desktop apps that are open should be restarted. Make that restart a step in your rollout.

If Claude keeps crashing after the new version is installed, that is a known symptom with its own troubleshooting guide. You can also create a report for your Anthropic representative with **Help → Troubleshooting → Generate Diagnostic Report**, followed by **Export to file**.